The inventory-planner skill in Anthropic's Small Business plugin explains why it caps orders at a season's end date. Sizing 60 days of stock at the busy rate, six weeks before the busy period ends, buys a month of stock for demand that will not happen, and that stock stays on the shelf until next year at the old cost. The owner can override the cap with the capped and uncapped numbers both in view. Some items are worth carrying over, such as a filter that keeps fine and only rises in price; for others, a slow off-season tail ties up cash.